Discernment checks for Claude Cowork are questions that Anthropic suggests for evaluating Claude's output at each durability level of a curriculum. At Basic, ask what would make the output wrong before you use it. At Middle, which includes connectors, ask whether the connector pulled what you actually needed or just what was easy to find. At Lasting, which includes scheduled workflows, ask when you last verified that the workflow still produces good work.